**Same URL in the logs, different type in the editor**

After switching her chatbot's calls to the beta namespace, Noor sees her type checker complain about return types. The proxy logs show unchanged URLs, so she wonders whether the switch did anything.

In the Anthropic Python SDK, the beta and non-beta message methods use the same paths and return different types:

- `client.messages.create(**params)`: POST /v1/messages, returns `Message`
- `client.beta.messages.create(**params)`: POST /v1/messages, returns `BetaMessage`
- `client.messages.count_tokens(**params)`: POST /v1/messages/count_tokens, returns `MessageTokensCount`
- `client.beta.messages.count_tokens(**params)`: POST /v1/messages/count_tokens, returns `BetaMessageTokensCount`

```python
# client is the SDK client; each dict holds that request's keyword arguments
count = client.beta.messages.count_tokens(**count_params)  # BetaMessageTokensCount
reply = client.beta.messages.create(**create_params)       # BetaMessage
```

Matching paths are therefore expected. Noor fixes the errors by changing her annotations from `Message` to `BetaMessage` and from `MessageTokensCount` to `BetaMessageTokensCount`.